Enterprise Frontier Safeguards (EFS), the beta Zero Data Retention offering for eligible organizations using Claude's most capable models, is reached through different channels depending on the cloud platform. On Claude Models on Google Cloud (Google managed), you get access through your Anthropic account team. On Amazon Bedrock, you get access through AWS.